**How to manage an organization's plugin with the Anthropic TypeScript SDK**

These steps use the beta resource `client.beta.organization.plugins`. Here `client` is your SDK client, and each `...Params` variable is the parameters object for that request.

1. **Create the plugin.** Call `create({ ...params })`, which posts to /v1/organizations/plugins and gives you a `BetaPlugin`.
2. **Add a version.** Pass the plugin's ID to `versions.create(pluginID, { ...params })`. The SDK sends POST /v1/organizations/plugins/{plugin_id}/versions and returns a `BetaPluginVersion`.
3. **Check the versions.** A GET on that same path, made by `versions.list(pluginID, { ...params })`, returns a `BetaPluginVersionsPageCursor`.
4. **Read or edit the plugin.** Use `retrieve(pluginID, { ...params })` for a GET and `update(pluginID, { ...params })` for a POST. Both address /v1/organizations/plugins/{plugin_id}, and both return a `BetaPlugin`.
5. **Look at its shares.** The call `shares.list(pluginID, { ...params })` requests GET /v1/organizations/plugins/{plugin_id}/shares and produces a `BetaPluginSharesPageCursor`.
6. **Delete it when it is no longer wanted.** The method `delete(pluginID, { ...params })` issues DELETE /v1/organizations/plugins/{plugin_id}, and its result type is `BetaDeletedPlugin`.

To see the organization's plugins at any point, call `list({ ...params })`, which takes no ID. It maps to GET /v1/organizations/plugins and returns a `BetaPluginsPageCursor`.

```ts
const plugins = client.beta.organization.plugins;

const plugin = await plugins.create({ ...createParams });
const version = await plugins.versions.create(pluginID, { ...versionParams });
const versions = await plugins.versions.list(pluginID, { ...listParams });
const shares = await plugins.shares.list(pluginID, { ...shareParams });
const deleted = await plugins.delete(pluginID, { ...deleteParams });
```

In this code, `pluginID` holds the ID of the plugin being managed.